Create Workspace on Claude Platform on AWS is a POST to the regional `aws-external-anthropic` host. curl signs the request with `--aws-sigv4` and takes the AWS access key and secret from `--user`. Besides `Content-Type` and `anthropic-version`, the call carries `x-amz-security-token` with the session token and `anthropic-workspace-id`.

```bash
curl https://aws-external-anthropic.$AWS_REGION.api.aws/v1/organizations/workspaces \
    -H 'Content-Type: application/json' \
    -H 'anthropic-version: 2026-10-21' \
    --aws-sigv4 "aws:amz:$AWS_REGION:aws-external-anthropic" \
    --user "$AWS_ACCESS_KEY_ID:$AWS_SECRET_ACCESS_KEY" \
    -H "x-amz-security-token: $AWS_SESSION_TOKEN" \
    -H "anthropic-workspace-id: $ANTHROPIC_AWS_WORKSPACE_ID" \
    -d '{
          "name": "Workspace Name",
          "display_color": "#6C5BB9",
          "tags": {
            "env": "prod",
            "team": "platform"
          }
        }'
```